**Approving every edit and command in Claude Code**

Some users want to see each action before it happens, so that no file is edited and no command is run until they have said yes. Claude Code offers that level of involvement through the permission mode named Manual mode, in which Claude requests approval for every file edit and every command. The Shift + Tab shortcut switches between this mode and the others.